An auction house's lot description tool separates its Go code into two layers. One layer prepares the request for the Claude API, and a shared sender makes the call. A new undocumented value must ride in the request's payload, but the sender accepts only the prepared struct, and its owner doesn't want to widen the function for one caller.

The Anthropic Go SDK offers two routes into the JSON request body. One is the `option.WithJSONSet()` request option, which is supplied to the client or to an individual request. The other is calling `SetExtraFields` on the params struct, the value that holds a request's parameters, such as `anthropic.MessageNewParams`.

`SetExtraFields` suits this layout: the preparing layer calls it, and the sender stays unchanged. It applies to the JSON body. An undocumented parameter that belongs in the query string uses `option.WithQuery()`.